With a two-day pilot ahead, a startup's only infrastructure person wants the smallest workable setup that lets a dozen developers sign in and reach Claude through a company-run service. She doesn't want to decide on spend rules or monitoring yet.

The Claude apps gateway allows this, because its `gateway.yaml` file has just five required sections:

- `listen`: bind address, public URL and TLS termination
- `oidc`: the identity provider and who may sign in
- `session`: the bearer tokens the gateway mints
- `store`: PostgreSQL
- `upstreams`: where inference goes

Every other section, such as `pricing`, `managed` or `telemetry`, is optional, and an omitted section takes its defaults. She fills in the five required sections for the pilot and leaves the rest out until the team needs them.